**Doesn't selecting a profile override my other credentials?**

*Our sandbox image already exports an API key. I set `ANTHROPIC_PROFILE` to the Linked billing customer's profile, so I assume the key gets ignored.*

That assumption is unsafe: any other credential in the sandbox can take precedence over the profile that holds the customer's OAuth access token. Remove them all. The ones to look for include:

* `ANTHROPIC_API_KEY` and `ANTHROPIC_AUTH_TOKEN`, both environment variables
* `CLAUDE_CODE_OAUTH_TOKEN`, Claude Code's environment variable
* `apiKeyHelper`, a Claude Code setting

```bash
unset ANTHROPIC_API_KEY ANTHROPIC_AUTH_TOKEN CLAUDE_CODE_OAUTH_TOKEN
```

Because `apiKeyHelper` is a setting, remove it separately. The list isn't exhaustive, so clear any other credential too. Linked billing uses Claude Platform OAuth, which is in beta.